Harness/infra, one of five root-cause buckets in `/claude-api hillclimb`, covers infrastructure failures in the eval of a Claude-powered app, and they arrive in two forms. In the first, the case errors before the model produces any scorable output, through an auth failure, timeout, rate limit or environment setup problem. In the second, which only some harnesses produce, the failure is recorded as a score of zero. Those zeros are identified by markers in the transcript: retries exhausted, stall ceilings or empty outputs.